**A five-minute tool behind a Claude Enterprise MCP tunnel**

*New to MCP here. My export tool usually needs about five minutes. Since the tunnel runs on our own hosts, are we free of timeouts?*

Hosting the tunnel stack yourself doesn't remove the limit. A tool call through a Claude Enterprise MCP tunnel can run for up to 240 seconds, which is four minutes, under the size and timeout limits for connectors. A five-minute export is 300 seconds and doesn't fit, so design the tool so that each call finishes within 240 seconds. Staying under the limit isn't a guarantee of completion either. A call in progress can fail when the tunnel client's connections close, and a longer call carries more of that risk.